Professor Daniel MacArthur of the Centre for Population Genomics described what he called a compounding problem in genetic diagnosis. If a family's first test gives no answer, many years may pass before it is analyzed again, even though new disease genes are published every week. He told Anthropic that his team was building AI tools to change this, with the aim of giving answers back to families "not in years or even weeks, but ideally in hours."